# Worked example: few-shot prompting on a speedometer image

Few-shot prompting means showing Claude solved examples before the real question. The Claude Cookbook vision notebook (May 8, 2024), written with the Anthropic Python SDK and the model name `claude-opus-5-5`, applies it to a speedometer.

**The problem.** A picture of a speedometer at 140 miles/hour was sent with "What speed am I going?" and no examples. The recorded reply had the right number and the wrong unit: 140 kilometers/hour.

**The fix.** Two example exchanges go ahead of the real image. Each pairs a user turn (image plus question) with an assistant turn that gives the correct answer in miles per hour. Every picture travels as an image content block whose `source` carries `"type": "base64"`, a `media_type` and the encoded `data`. These files are .png, so the media type is `image/png`; a .jpg would take `image/jpeg`.

```python
import base64
from anthropic import Anthropic

client = Anthropic()
MODEL_NAME = "claude-opus-5-5"

def ask(path):
    with open(path, "rb") as f:
        data = base64.b64encode(f.read()).decode("utf-8")
    return {
        "role": "user",
        "content": [
            {"type": "image", "source": {"type": "base64", "media_type": "image/png", "data": data}},
            {"type": "text", "text": "What speed am I going?"},
        ],
    }

message_list = [
    ask("70.png"),
    {"role": "assistant", "content": [{"type": "text", "text": "You are going 70 miles per hour."}]},
    ask("100.png"),
    {"role": "assistant", "content": [{"type": "text", "text": "You are going 100 miles per hour."}]},
    ask("140.png"),
]
response = client.messages.create(model=MODEL_NAME, max_tokens=2048, messages=message_list)
```

**The outcome.** With the examples in place, the notebook's reply gave 140 miles per hour.

**A limit.** Examples improve accuracy on visual tasks, but few-shot prompting with images does not always work. The notebook recommends trying it on your own use case.